**How do I tune and tag what the desktop app sends to our collector?**

*We send telemetry from Claude Desktop to our own collector under Claude for Government. I'd like to adjust the amount of app logging we receive and stamp our own labels on the records. Where do I look?*

Go to Config > Compliance and telemetry, where Claude for Government release 2026.08.24.1 added two settings. "Application event level (Claude Desktop)" chooses how much of Claude Desktop's application event log goes to your telemetry collector. "Telemetry resource attributes (Claude Desktop)" adds your own labels to every record. Keep label values short: release 2026.09.02.1 made the resource attributes setting refuse a value longer than 255 bytes, with a space or an accented letter counting as three or more bytes.